A tax-preparation helper sees its busiest week in April, and the team plans to move all production traffic to its newly created Claude Platform on AWS organization the Friday before. They assume the new organization has the same headroom as their direct Anthropic account.

That assumption needs checking first. New Claude Platform on AWS organizations are placed on the Start tier for rate limits, and the new organization is independent of the older one. Before shifting production traffic, the team should compare its current rate limits with the load it expects.

If the Start tier falls short, higher limits can be requested in the Claude Console; Anthropic manages rate limits and quotas on this platform. Meanwhile both organizations can serve traffic in parallel, so the team can leave the April peak on the existing account and shift workloads gradually.